`workspace_name` is a read-only String attribute of the `anthropic_federation_rule_workspace` resource, which enables a federation rule for a workspace in the public beta Anthropic Terraform provider. It holds the workspace's display name. The value is not always present: it is populated when listing, but it is null in the enable response, the response returned when the rule is enabled for the workspace.